A data analyst named Tomás has imported his Claude Desktop on third-party (3P) export onto a replacement computer and wants his tools and recurring jobs working again. Because an import brings them in turned off, he switches each kind on in its own place:

* **Plugins and skills**: he opens **Plugins > Your plugins > Show all** and finds the turned-off ones under **Not active**. He enters any keys or settings a plugin needs.
* **Scheduled tasks in the Claude tab**: he opens **Scheduled** in that tab. His Monday summary read from a folder of spreadsheets, so he chooses that folder again.
* **Code scheduled tasks**: he opens **Scheduled** in the **Code** tab.

For each scheduled task, Tomás first turns it off on the old computer so it doesn't run on both.